**I read the MCP Filesystems Working Group charter when it first came out, and I don't recall search or typed errors being in it. Am I misremembering?**

Your memory is fine; those topics were added later. The initial charter of the Model Context Protocol (MCP) Filesystems Working Group was dated 2026-08-24. On 2026-09-10 the scope was broadened to filesystem semantics. Then, on 2026-10-27, search, bulk reads and typed errors were added to the resource scope. Anyone working from the August 2026 version is missing both revisions, and the September version lacks the three additions made in October.